Ingrid, a site reliability engineer, wants her on-call channel to get a message whenever someone kicks off a mass deletion in the company's Claude organization. Today the team depends on administrators remembering to announce it.

The Claude API's compliance activity feed has an activity for this event: `org_bulk_delete_initiated` (the `OrgBulkDeleteInitiated` object) records that organization bulk deletion was initiated. Her scheduled job can request only that type:

```
GET /v1/compliance/activities?activity_types[]=org_bulk_delete_initiated
```

The record marks the start of the deletion, so her alert should say "initiated" and not "finished". Alongside `type`, it carries `actor` and the optional `id`, `created_at`, `organization_id` and `organization_uuid`; the last two can also be null. The `activity_types[]` filter cannot be combined with `exclude_activity_types[]`, and the job should keep paging until `has_more` is `false`.